A genealogy hobbyist on a Pro plan connects a large folder of scanned letters to Claude and wonders whether the whole collection gets uploaded when she asks about one letter. It doesn't. With Claude Cowork in the cloud, where tasks run on Anthropic's servers, her folders stay on her computer. Claude reaches only connected folders, through the Claude Desktop app while it is open, and when a task needs a file in the cloud, Claude fetches a copy of just that file.

To remove those copies, she deletes the session; the copies Claude fetched are deleted too, per Anthropic's data retention practices. Her other question, whether her conversations are used to improve Claude, is answered by the "Help improve our AI models" setting in Settings > Privacy, which she can open to check.